**Worked Example: Assessing a Loan Application with Parallel Agents**

To illustrate a multi-agent parallel workflow, Anthropic's guide "Building Effective AI Agents" describes a hypothetical financial institution that evaluates loan applications and investment proposals. The flow runs as follows.

1. A loan application or investment proposal is submitted for risk evaluation.
2. A data aggregation agent collects the relevant information, including credit reports, financial statements, market data, regulatory filings and historical performance metrics.
3. Four agents analyze it simultaneously, each with its own tools. They cover credit risk, market risk, operational risk and regulatory compliance.
4. A risk aggregation and decision engine consolidates the assessments and weights them according to institutional policies.
5. Decision makers receive risk scores, approval/denial recommendations and detailed analysis reports.

Step 3 is what the guide calls concurrent orchestration: multiple agents working on one task at the same time, each supplying independent analysis from its specialization. The guide compares it to the fan-out/fan-in cloud design pattern. Agents in this pattern do not pass results to each other, although one might invoke additional agents through its own orchestration approach. A system can call every registered agent deterministically or select agents dynamically according to task requirements.

Step 4 aggregates the results, which the guide describes as common in the pattern but not required. The merge is also where several of its warnings apply. It advises against parallel patterns when no clear conflict resolution strategy exists for contradictory results from the agents, or when the aggregation logic is too complex or lowers the quality of the results. It also rules the pattern out when agents running simultaneously cannot reliably coordinate changes to shared state or external systems.